**An exported registry file now asks for admin rights**

A Windows technician exports settings from the Setup window of a third-party (3P) Claude Desktop deployment and sends the `.reg` file to staff, as he has done before. This time, standard users can't import it.

Claude Desktop v2.37337.1 (2026-10-13) changed the Setup window's `.reg` export to write machine policy (`HKEY_LOCAL_MACHINE`) instead of user policy (`HKEY_CURRENT_USER`). Importing the file has needed administrator rights since then.

He has two ways forward. To keep machine policy, he imports the file with administrator rights on each PC. To deploy it as user policy, he first edits the exported file and makes this replacement before distributing it:

```text
HKEY_LOCAL_MACHINE  ->  HKEY_CURRENT_USER
```